**Q: Checking my understanding of Jira Cloud's `/rest/api/3/search/jql`: I page with a token and never get told how many results exist in total. Is that right?**

That's right. The response has the shape `{issues, isLast, nextPageToken}` and includes no total count. To continue, pass the `nextPageToken` you received back in the next request. The token is absent on the last page.

```json
{"jql": "...", "fields": ["summary"], "nextPageToken": "..."}
```

Page size is set by `maxResults`. The endpoint reference in the `jira-api` skill of Anthropic's anthropics/claude-tag-plugins repository gives its default as 50. It can go up to 5000, but that ceiling applies when only `id`/`key` is requested.